**An error status does not prove that nothing happened**

A plugin can exist on the server although the client that uploaded it saw only a `503`, a `500`, or no response at all. For that reason an upload of a plugin or version to the Plugins API (Claude Enterprise) must not be resent blindly. The same uncertainty shows up when deleting a plugin or removing an installation setting, the rule for who can use a plugin. There the second attempt answers `404` if the first one worked. Confirm that the IDs you sent are right, then record that `404` as a completed removal.